While tuning a crossword-clue generator, a developer hears from a teammate that a Claude API reply contains a property her editor's auto-complete never offers. Her workaround is to call `message.to_json()`, parse the string again and dig for the key.

That round trip is unnecessary in the Anthropic Python SDK. Responses are Pydantic models, and an undocumented response property is kept on the model as an extra field. She can read a single one as an attribute, in the form `response.unknown_prop`, where `unknown_prop` stands in for the real name. To see every extra field together, she reads `response.model_extra`, which is a dict.

```python
from anthropic import Anthropic

client = Anthropic()

response = client.messages.create(
    model="claude-opus-5-6",
    max_tokens=1024,
    messages=[{"role": "user", "content": "Write a clue for OTTER."}],
)

print(response.model_extra)  # all extra fields, as a dict
```